Claude for PowerPoint, the Claude add-in for Pro, Max, Team, and Enterprise plans, can convert bullet points into diagrams and into native PowerPoint charts. Native here means that the visuals are ones you can edit directly, not static images. The add-in can also pull in external context, information from outside the deck, and it does this through connectors.